Delete Service Account Workspace Member, a beta organization endpoint of the Claude API, returns a three-field object on success. `type` is `"service_account_workspace_member_deleted"`, while `service_account_id` and `workspace_id` repeat the IDs named in the delete request:

```json
{
  "service_account_id": "service_account_id",
  "type": "service_account_workspace_member_deleted",
  "workspace_id": "workspace_id"
}
```

Because a delete against the implicit default-workspace membership returns 200 as a no-op, receiving this object does not by itself show that a membership ended.